**Why a valid plugin ID may not be addable to a Bundle**

Having a `plugin_` ID doesn't guarantee that the plugin can join a Claude Tag Bundle, the object that supplies Claude with tools in Slack. The Claude Tag API, a beta for Claude Enterprise organizations only, won't add a plugin unless it meets the conditions for adding plugins. Entry rules and limits also apply to the Bundle's list of plugins. When building a pipeline that sends plugin lists, the place to look up which plugins are allowed, along with those entry rules and limits, is the Claude Tag Bundle rules and limits.